Every request from a museum's audio-guide app begins with the same house-style instructions, about 900 tokens long. On Claude Sonnet 4.6, the developer gave up on reusing that repeated text across calls because it was too short to qualify.

Prompt caching is the Claude Platform feature for this, and on Claude Sonnet 5.6 the minimum cacheable prompt is 512 tokens. Claude Sonnet 4, Sonnet 4.5, Sonnet 4.6 and Sonnet 5 need at least 1,024 tokens, and Claude Haiku 4.5 needs at least 4,096. The museum's instructions fell under the 1,024 minimum but clear 512.

After migrating to Claude Sonnet 5.6, the developer can cache the instructions at their current length. The app's other short prompts deserve a recount on the new model, since the same text produces about 30 percent more tokens than on Claude Sonnet 4.6, depending on the content. Anything still below 512 tokens can't be cached.